Captions that are still updating and captions that are finished take different paths in the Zoom plugin's React `LiveTranscription` sample for the Zoom Video SDK for Web. An unfinished result is written to the Map `interimMap` with `isFinal: false`, after which the handler forces a re-render as shown here:

```typescript
// Force re-render
setTranscriptions(prev => [...prev]);
```

A finished result triggers `interimMap.delete(key)` and is added to the end of the `transcriptions` array with `isFinal: true`. The handler chooses between these paths by reading the boolean `done` field of the `caption-message` event payload, where false means interim and true means final.